Over 50 million meetings summarized using a company's own model: this was the number announced by Otter, and Anthropic's case study dates the announcement to the year before the study itself. Claude's role is described separately. Otter processes millions of meetings every day, according to the case study, and Claude lets the AI Meeting Assistant draw more valuable insights out of them.